Content decides whether a system-role entry may lead a conversation in the Claude Messages API. On models that support mid-conversation system messages, the array below is invalid because its opening system message carries text:

```json
[
  {"role": "system", "content": "Use metric units."},
  {"role": "user", "content": "How tall is Mont Blanc?"}
]
```

Opening with `tool_addition` or `tool_removal` blocks (beta) is barred as well. The fix is to move "Use metric units." to the top-level `system` field. The exception that may come first is an effort-only message, which has empty content and just sets the effort level.